**Q: New to this. The CMEK checklist I inherited says "get Access Transparency approval." Who grants that, and does it start the logging?**

Anthropic grants the approval, and you need it, along with the Compliance API turned on, before attaching a customer-managed encryption key (CMEK). How you get it depends on what your organization has. Enterprise Frontier Safeguards and Enterprise Data Controls both include it. An organization with neither asks its Anthropic account representative.

The approval does not start the logging. Access Transparency is the audit record of Anthropic employees viewing your covered content, and approval alone doesn't turn it on. Attaching the key afterward can turn it on, and its scope then depends on your organization's product or platform.